# Worked example: reviewing a session's edits with Claude Code 2.1.334

Priya uses the Claude Code extension for VS Code with its new look turned on, on version 2.1.334 (December 1, 2026). She asks Claude to refactor `services/billing/invoice.ts`.

While Claude works she queues a follow-up message, then spots a mistake in it. The release gave queued messages in the new look three actions, Remove, Edit and Send now, so she edits it. A later reply fails on a server overload, and she presses the Try again button beneath it, which also appears after a server error or a lost connection. When a reply contains a sentence she doubts, she selects it and chooses Side question; Quote is offered for selected text as well. Another reply includes a Mermaid diagram, which the new look displays in place.

To inspect the result she runs the "Review Session Changes" command. It opens the files Claude edited in the session in a single diff tab, and the count of changed lines in the chat header opens the same view.

She commits and runs `/code-review` locally. Her repository contains:

```
services/billing/REVIEW.md
services/billing/invoice.ts
```

Version 2.1.334 added folder-level REVIEW.md support, so a local review also follows REVIEW.md files in folders above a committed change. The billing folder's file applies to hers.

For the next task she runs "New Session", the command formerly named "New Conversation". The release also lifted the cap on grouped sessions from 1,000 to 10,000 per project. Leaving the new look is possible through "Turn off new look…" in its command menu.